**If I type "don't push until I've reviewed" in Claude Code, is that enough to guarantee no push happens?**

It helps, but it guarantees nothing. In auto mode, the classifier model that checks actions before they run treats a sentence like `don't push until I've reviewed` as a signal to block. Two weaknesses remain. The classifier is a model reading the transcript, so it's making a judgment call. Your sentence can also disappear when Claude Code compacts the conversation, which happens automatically before the context window fills.

For a restriction that really matters, write a deny rule, a permission rule that Claude Code applies itself in every permission mode:

```json
{
  "permissions": {
    "deny": ["Bash(git push *)"]
  }
}
```